# Pre-release checklist for Claude Code plugin authors

A Claude Code plugin that works on its author's machine will meet other operating systems, other install routes, and requests phrased by other people. Work through these checks before sharing it.

**Hooks on Windows**

- [ ] Test whether each hook script tolerates forward slashes. On Windows with Git Bash installed, shell-form hooks go through Git Bash by default, and `${CLAUDE_PLUGIN_ROOT}` arrives as `C:/Users/you/...` so that Bash doesn't read backslashes as escapes. Native Windows binaries, MSYS tools, and Bash builtins all accept this form.
- [ ] For a script that needs `C:\Users\you\...`, use an exec-form hook (a direct process spawn with an `args` array) or add `"shell": "powershell"` to the hook. Both keep native paths.

**Configuration through `userConfig`, the options a plugin declares for its users to set**

- [ ] Tell shell users to pass their values. `claude plugin install` in the shell doesn't prompt for these options, but it saves whatever arrives as `--config KEY=VALUE`.
- [ ] Tell VS Code users what to expect. After an install from the extension's Manage plugins dialog, a form asks only for unset options that are `required` and lack a `default`; the rest are set in the plugin's options form.
- [ ] Mention the version limit. Before v2.1.285, a VS Code install showed no options form, and those users need `/plugin configure <plugin>@<marketplace>` in a terminal session.

**Skill triggering**

- [ ] Ask for the task in plain language as well as typing `/<plugin>:<skill>`. If only the typed command works, check first for `disable-model-invocation: true`, second for a description that doesn't match how people ask, and third for a truncated description.